An Anthropic API key is a prerequisite for the Autonomous Coding Agent Demo, the `autonomous-coding` project in anthropics/claude-quickstarts that builds applications over multiple sessions with the Claude Agent SDK. The key is supplied through the shell environment as an exported variable:

```bash
export ANTHROPIC_API_KEY='your-api-key-here'
```

Checking that `ANTHROPIC_API_KEY` has been exported this way is the remedy the README gives for the problem it labels "API key not set".